**Q: I've shipped a few Unity titles and I'm trying out Unity's official Claude Code plugin. My understanding is that I don't have to call up its skills by hand each time I start on a task. Is that correct?**

Yes, that is correct. According to the plugin's listing on the Claude marketplace, the curated skills in Unity's official plugin load automatically when you work on a Unity project in Claude Code. The condition for automatic loading is the project: it has to be a Unity project, and you have to be working on it in Claude Code. The skills that load this way cover subjects such as uGUI and UI Toolkit, tilemaps, localization, and Shader Graph.